**If I'll want a cutoff eventually, why not grade pass/fail from day one?** The stakeholder for our Claude app said "shorter is better, but not at the cost of completeness," and I need to encode that in the eval.

That sentence describes a tradeoff, and tradeoffs are better served by a continuous measure that the eval reports than by a hard pass/fail line. The reason is asymmetry. With a continuous score on file, you can apply a threshold whenever you like. With a binary grade, the shape of the tradeoff between brevity and completeness has been thrown away, and all you hold is a pass or a fail per case. Report the continuous value now and add the cutoff later if you need one.